A fitness-app developer has the right key for the company's model relay, yet the relay treats the workout-planning agent's calls as if no key came with them. The relay reads only the `x-api-key` header. The developer starts sketching a small forwarder to move the key from one header to the other.

The self-hosted Claude Managed Agents server has a setting for this. Under the `gateway` provider, when nothing else is specified, the server sends the key as `Authorization: Bearer <key>`. Adding `send_as` to `inference.credentials` names the header that carries the key instead:

```yaml
inference:
  credentials:
    supplier: env
    env: { var: LLM_GATEWAY_KEY }
    send_as: { header: x-api-key }
```

For a gateway that does expect a bearer credential in `Authorization`, leave the `send_as` line out.